The MCP release cycle, as defined in SEP-3398 (a Model Context Protocol process proposal accepted on 2026-10-14), lasts eight months for each specification release. It starts eight calendar months before the target release date and has three phases. The first two months are planning. A defined review window for the Core Maintainers comes second. Stabilization is the last phase, and publication follows it.